**Actors (Apify)**

Actors is the name that Apify gives to the tools in its marketplace. Apify's plugin listing in the Claude marketplace says that Actors can be used to extract structured data from social media, e-commerce, search engines, maps, travel sites, "or any other website." The term also appears in the names of several of the plugin's tools, including `search-actors`, `fetch-actor-details` and `get-actor-run`.